A pasted Godot error or piece of GDScript, a question about how to do or fix something in a Godot project, and a request for a game, a mechanic or a script made with Godot or GDScript all fall under the stated uses of one plugin component. Those uses also extend to work that involves C# or an add-on. The component described this way is godot-game-design, which is included in Godot Game Design, a plugin listed in the Claude marketplace.